**Signed in, with the tools still untested**

A manufacturing team wants plant supervisors to ask Claude about machine maintenance tickets. The developer has logged in successfully and is about to tell supervisors that ticket search is ready, although nobody has run a search yet.

The ticket system is an MCP server, which offers tools that Claude can call, and Claude reaches it through an MCP tunnel in Claude Enterprise. Verification has two parts. The first covers OAuth sign-in: on a device that can reach the authorization endpoint (the sign-in URL), the developer connects the connector from their own connector settings in claude.ai, signs in, approves access, and sees the connector show as connected.

The second part covers the server's tools and is a separate step: test the tunnel with a tool call. For this team, that means having Claude call the ticket search tool before the announcement goes out.